A sales manager wants something that sits in on her team's Zoom calls, writes down what is said and produces a short recap afterwards, without a colleague having to attend and take notes. What she is describing is a meeting bot.

The meeting-bots use-case guide in the partner-built Zoom plugin, part of the anthropics/knowledge-work-plugins repository on GitHub, defines meeting bots as headless applications that join Zoom meetings as participants. Once in the meeting, they perform tasks such as recording, transcription, real-time AI processing or automated interactions. The guide names sentiment and summarization as examples of that AI processing.

Her request fits the definition on three counts: the bot joins the call programmatically as a participant, it transcribes in real time from the raw audio it can access, and its AI processing produces the summary.